**Steps for importing from Claude for Government Web into Claude Desktop**

*Where is the import, and what do I click?*

Update Claude Desktop first, and use the same work email you had on the web app. Then:

1. Open Settings, then **Import and export**, and select **Import**.
2. Select **Sign in to Claude for Government Web**, then **Sign in**. Claude shows a one-time code and opens a browser tab.
3. Enter the code in that tab and approve the request, using your work account if asked to sign in.
4. Back in Claude, check that the email shown is yours, select **Fetch export**, and wait for the download.
5. Select **Continue**, review what will be added, and select **Import**.
6. The dialog reports what came over. Select **Done**.

Projects that others shared with you are not included.